**Pairing session: a first compaction request to Claude Opus 5.6 in Go**

Two engineers were adding compaction to a Go program that calls the Claude API. Compaction is a beta context-management edit, and its response can include a compaction block that holds a summary.

The newer engineer looked for a `ContextManagement` field and was told where it lives. "Compaction and context editing are beta features, so you work on the SDK's beta surface. The struct is `BetaMessageNewParams`, the history is `[]anthropic.BetaMessageParam`, and the method is `client.Beta.Messages.New`." They typed the full request:

```go
params := anthropic.BetaMessageNewParams{
    Model:     "claude-opus-5-6",
    MaxTokens: 16000,
    Betas:     []anthropic.AnthropicBeta{"compact-2026-01-12"},
    ContextManagement: anthropic.BetaContextManagementConfigParam{
        Edits: []anthropic.BetaContextManagementConfigEditUnionParam{
            {OfCompact20260112: &anthropic.BetaCompact20260112EditParam{}},
        },
    },
    Messages: []anthropic.BetaMessageParam{ /* ... */ },
}

resp, err := client.Beta.Messages.New(ctx, params)
if err != nil {
    log.Fatal(err)
}
```

"For the next turn I'll call `NewBetaAssistantMessage`," the newer engineer said. Her colleague answered that the Anthropic Go SDK has no such constructor, and that the response converts itself:

```go
params.Messages = append(params.Messages, resp.ToParam())
```

She then suggested printing the summary to see what Claude had written. He declined, because the summary text can contain secrets and must never be shown or logged. They settled on a check that detects the block and throws its value away with `_`:

```go
for _, block := range resp.Content {
    if _, ok := block.AsAny().(anthropic.BetaCompactionBlock); ok {
        fmt.Println("compaction block")
    }
}
```